"What If the Refiner Built This" is a plugin listed on the Claude marketplace, at claude.com/marketplace/plugins/what-if-the-refiner-built-this. Its listing credits it to Lex from SigmaStudioz. The plugin includes one component, a skill whose name is the title written in lowercase with hyphens: `what-if-the-refiner-built-this`. The marketplace page carries an "Add to Claude" link.